**Q: Ruff rules to know in anthropic-sdk-python?**

The `select` list, which names the Ruff rules that are switched on, is short in the anthropic-sdk-python repository. Its CLAUDE.md calls out two rules.

`T201` bans `print` outside four directories: `tests/`, `examples/`, `scripts/` and `bin/`. `TID251` bans `functools.lru_cache`, and code should use the `lru_cache` from `_utils` in its place.

Check the list before adding a suppression comment. A `noqa` for a rule that isn't selected does nothing, so CLAUDE.md says not to add one. Ruff runs as part of `./scripts/lint`.